The practice profile of the Claude for Legal `privacy-legal` plugin, stored in its CLAUDE.md configuration file, is not static and improves with use. Skills tell the user when an output relied on a default that should be tuned. The `policy-monitor` skill watches for drift between policy and practice and proposes updates. A user can change the profile by re-running setup, editing the file directly, or telling a skill to record a new position.